**I'm pretty new to this, and our team keeps all its work in Zoho Projects. If we add the Zoho Projects connector to Claude, do I have to learn special commands, or can I just ask for things in ordinary words?**

Ordinary words are the intended way to use it. According to its listing in Anthropic's Claude marketplace, the Zoho Projects MCP connector enables AI assistants to interact with projects, tasks, milestones and timesheets using natural language. Those four kinds of Zoho Projects records are the ones the listing names. The connector supplies MCP tools, which are operations that an assistant can call, and through them the assistant reads your data or, with the required permissions, changes it.